**The `serviceAccount:` prefix in EFS policy entries**

`serviceAccount:` goes in front of each address when you allow the accounts for Enterprise Frontier Safeguards (EFS, beta) customer-owned storage in a Google Cloud organization policy. An entry looks like this:

```
serviceAccount:anthropic-efs-verify@anthropic-storage-us.iam.gserviceaccount.com
```

Update every constraint that applies to the project. `constraints/iam.managed.allowedPolicyMembers` holds single accounts, so add all the required ones to it: Anthropic's seven `anthropic-efs-*` accounts and your project's Cloud Storage service agent. Allow up to 15 minutes for the change to take effect.